**ANTHROPIC_API_KEY in the LlamaIndex SubQuestionQueryEngine recipe**

`ANTHROPIC_API_KEY` is the environment variable that carries the Claude API key in the Claude Cookbook's SubQuestionQueryEngine recipe (March 1, 2024), a Python notebook that runs LlamaIndex with Claude Opus 5.5. The notebook assigns it through `os.environ` after installing its packages and before creating the LLM object. Replace the placeholder string with a real Claude API key:

```python
import os
os.environ["ANTHROPIC_API_KEY"] = "YOUR Claude API KEY"
```